**Q: I'm new to this. We connected a Google Cloud identity to Claude Tag through Federated agent access, and Claude just replies `injection failed` with a 502. It doesn't say why. What could be wrong?**

That message appears when Google's token exchange rejects Claude's identity token, or when the service account impersonation that follows the exchange is refused. Claude's message doesn't say which check failed, so you have three causes to consider:

1. The workload identity pool's provider, or the provider's attribute condition, doesn't accept the token.
2. The federated identity can't act as the service account you named.
3. A VPC Service Controls perimeter refused the request.

Your Cloud Audit Logs can record the reason, so look there first.